A machine can lack the official Anthropic plugin marketplace even though policy allows it. One common cause is that Claude Code has run there only through the VS Code extension, or non-interactively before any interactive terminal session. Another is an earlier interactive terminal session under a policy that blocked the marketplace, like the empty-array lockdown; the blocked attempt is recorded and not retried once policy changes. These are gaps in automatic registration, which happens at a fresh machine's first interactive terminal session when `strictKnownMarketplaces` lists `anthropics/claude-plugins-official`. That entry also keeps an existing registration available.